**Storage stops being reclaimed during a server or key problem**

Normally, a self-hosted Claude Managed Agents session on Kubernetes gives up its `/workspace` volume within 20 minutes of being deleted, or in about 5 minutes when an error ends it. If volumes stay well past those times, look at the link to the server. Nothing is freed while the server is unreachable, and nothing is freed while the server rejects the environment key presented to it. The component doing this work, and blocked in both cases, is the dispatcher.